**Reference card: what a reply from `/claude-api latency-optimize` contains, and how it ends**

`/claude-api latency-optimize` helps shorten the wait in applications built on the Claude API. It aims for the lightest response that serves the request, so the text after the subcommand shapes the reply. A *lever* is one kind of change that can cut the wait, such as caching.

| You write | The reply contains | It ends with |
|---|---|---|
| "links are all I need" | Documentation links for the levers that fit, Reduce Latency first, a few words each; pages that don't load are omitted | Nothing: no plan, edit, run or offer |
| "just list the levers" | Usually a handful of options for your workload, one line each with its risk | Nothing further |
| "is fast mode worth it for us?" | An answer for your code: whether the lever is likely worth measuring and why, cost next to gain, no files changed | One offer to measure, with a price |
| nothing after the subcommand | A profile drawn from the API-calling code and timing logs, then two or three changes described with their risks but not made | The expected cost of timing them and a request for approval |

With the bare subcommand, a repository that never calls the Claude API produces a question about which code you mean.

**When you bring your own idea.** "Try caching and a smaller model" sets the scope. The reply says briefly whether each idea fits the code and what it can break, then moves to trying it with your metric, percentile and numbers. Another lever is mentioned in two cases only: the time is somewhere your idea can't reach, or your idea costs money while changes that add no cost move the same part of the task time. That mention comes once, after yours.